A message draft ready to send or a status update needs little space, so an interactive connector (a connector that shows a live app in Claude) can present it as an inline card within the conversation. Document editing, data visualizations and detailed project views suit fullscreen view, where the user can still type to Claude. Watching an app update next to an ongoing chat is the job of the side panel, whose title bar expands it to full screen. Claude Mobile lacks the side panel for now; it is reaching web and Claude Desktop accounts that have the new Claude experience.